`fmt.Print(deltaVariant.Text)` is the line that writes Claude's streamed text to the terminal in the Claude API Go SDK's plain streaming loop. It runs only when the event is an `anthropic.ContentBlockDeltaEvent` and that event's delta is an `anthropic.TextDelta`. The loop below has no other cases, so any event or delta of a different type passes through without output.

```go
for stream.Next() {
    event := stream.Current()
    switch eventVariant := event.AsAny().(type) {
    case anthropic.ContentBlockDeltaEvent:
        switch deltaVariant := eventVariant.Delta.AsAny().(type) {
        case anthropic.TextDelta:
            fmt.Print(deltaVariant.Text)
        }
    }
}
```